For a genealogy website, a freelancer must turn family-tree records into short biographies with Claude Opus 4.6. The site's owner sent her one secret string for Amazon Bedrock and no AWS access keys, and she wants a minimal Python script that proves it works.

That string is a Bedrock bearer token, and the Anthropic Python SDK's `AnthropicBedrock` client accepts it as `api_key`. The SDK version matters here. The latest SDK sends API version `2026-10-21` by default, which models numbered 4.6 or lower don't support on Bedrock, so such requests can return a 400 error. She installs the last major version before that API version and pins it:

```bash
pip install -U "anthropic[bedrock]<2"
```

The whole test call is then:

```python
from anthropic import AnthropicBedrock

client = AnthropicBedrock(api_key="your-bearer-token", aws_region="us-west-2")

message = client.messages.create(
    model="us.anthropic.claude-opus-4-6-v1",
    max_tokens=1024,
    messages=[{"role": "user", "content": "Hello!"}],
)
print(message.content)
```